**File access: Read and write in Claude Science**

**File access** is a Claude Science setting for a Linux machine connected with remote control (the **Add compute** command). Ask Claude to change or save files in a folder, and it can offer to switch **File access** from **Read-only** to **Read and write**. Accepting applies to every chat on that machine, and Claude can change files in most of your folders without asking again. Changes and deletions have no undo, and code could leave a file that later runs as you, outside the sandbox. Ask Claude to set **Read-only** to turn it off; code already running can change files until it stops.